# How to turn on spell checking in the Claude Code prompt

Claude Code can underline misspelled words in the prompt input while you type. The feature is off until you configure it, because the `spellcheck` setting is unset by default. Only the text in the input box is checked.

**1. Install a checker.** Claude Code relies on a spell checker that you install yourself: aspell, hunspell, or ispell.

**2. Pick the right file.** The scope of `spellcheck` is user or managed, so put it in `~/.claude/settings.json` or in the managed settings your organization deploys. When it is set at more than one tier, the block from the highest tier that sets it applies as a whole.

**3. Add the block.**

```json
{
  "spellcheck": { "enabled": true, "language": "en_GB" }
}
```

**4. Adjust the other fields if needed.**

| Field | Accepts | When left out |
| :- | :- | :- |
| `checker` | `"aspell"`, `"hunspell"`, `"ispell"`, `"auto"` | `"auto"`, the first of the three found on `PATH` |
| `language` | a string handed to the checker as its dictionary name | the checker's own dictionary |
| `color` | a terminal color name, `#rrggbb`, `rgb(r,g,b)`, `ansi256(n)`, or `ansi:<name>` | the theme's error color |

The `enabled` field is a Boolean. If two checkers are installed and you want a particular one, name it instead of leaving the choice to `"auto"`:

```json
{
  "spellcheck": { "enabled": true, "checker": "hunspell", "color": "#ff8800" }
}
```

This second block sets no `language`, so hunspell uses its own dictionary.